**Q: TestChimp MCP: any tools for bots or meetings?**

Yes. The tool list on TestChimp MCP's Claude marketplace listing has four bot tools: `ack-bot-events`, `get-bot-compat`, `get-bot-credentials` and `get-bot-profile`. It has two meeting tools, `get-meeting-set` and `get-meeting-transcript`. The same list also contains `approve-agentwatch-pairing`, `get-manual-session-details`, `get-batch-view-url` and `get-last-run-workflow-detail`. The listing, which presents TestChimp as a QA platform for coding agents used to plan, write, run and maintain tests from Claude, gives each of these tools by name and does not explain what each one takes or returns.